**Q: New here. Am I right that the anthropics/claude-ai-mcp repo on GitHub is basically a place for news and user feedback about MCP in Claude.ai?**

Yes, that matches how the repository describes itself. Its security policy, the SECURITY.md file, says in its scope statement: "This repository is for announcements and community feedback about MCP integration in Claude.ai." MCP is short for Model Context Protocol. The README puts it similarly, calling anthropics/claude-ai-mcp the communication hub for MCP integration in Claude.ai, where people can follow technical changes, report bugs and request features. Security vulnerabilities are the exception to that public feedback: the policy asks that they go to Anthropic's responsible disclosure program at https://www.anthropic.com/responsible-disclosure and not into public GitHub issues.